Helen's toy shop records are patchy: some rows have no description, some no cost, some no supplier. She wonders whether she can still get a buy list. The inventory-planner skill in Anthropic's Small Business plugin has a fallback for each of these gaps. Without an item name, it uses the SKU and says the name is missing. Without unit cost, which puts dollar figures on the buy list, it reports units only for that item and says why. An item with no vendor, which purchase order drafting needs, is grouped as "vendor unknown" and Claude asks about it. If pack size or MOQ (minimum order quantity) is absent, the skill rounds to whole units and notes that it was not applied. Unit price is optional, though useful for overstock cash and margin context.